**Q: I've been treating Managed Agents cloud sandboxes as covered by zero data retention, since each session gets a fresh container. Is that right?**

It isn't. Claude Managed Agents (in beta), cloud sandboxes included, is not eligible for zero data retention (ZDR). Each session does get its own isolated sandbox, a fresh Linux container, but sessions are stateful resources and their transcripts persist until you delete them.

One exception exists: self-hosted Managed Agents under Legacy ZDR. Both parts have to hold. The deployment must be self-hosted, meaning the sandboxes run on your own infrastructure, and the arrangement must be Legacy ZDR. A session in a `type: cloud` environment isn't self-hosted, so the exception doesn't reach it.